**Q: Python SDK, Claude Batch API. How do I submit, wait, and read results?**

Create the batch with a `custom_id` and `params` for each request, then poll `processing_status` until it equals `"ended"`. After that, iterate the results, use `res.custom_id` to match each one to its task, and confirm that `res.result.type` is `"succeeded"` before reading `res.result.message`. In this example, `tasks` maps your own IDs to request parameters such as the model, `max_tokens` and messages.

```python
import time
import anthropic

client = anthropic.Anthropic()

batch = client.messages.batches.create(
    requests=[{"custom_id": tid, "params": p} for tid, p in tasks.items()]
)

while client.messages.batches.retrieve(batch.id).processing_status != "ended":
    time.sleep(10)

messages, failed = {}, []
for res in client.messages.batches.results(batch.id):
    if res.result.type != "succeeded":
        failed.append(res.custom_id)
        continue
    messages[res.custom_id] = res.result.message
```